**Why a stray `node_modules` folder changes how a Bun skill script runs**

A TypeScript script bundled with an Agent Skill can run under Bun with no `package.json`: the first `bun run scripts/extract.ts` downloads the packages named in its imports into a global cache, and later runs are near-instant. A single `node_modules` directory anywhere higher in the directory tree stops this, and imports are then resolved the standard Node.js way. The behavior that gets switched off is Bun's runtime auto-install, which reads the pinned version from the import path.

```typescript
#!/usr/bin/env bun

import * as cheerio from "cheerio@1.0.0";
```